Nadia maintains a launcher that starts sandboxed jobs on Windows. A user with a very large profile reports that jobs fail within seconds while the sandbox's read permissions are being applied, and Nadia had expected them to queue.

In Anthropic Sandbox Runtime (srt) on Windows (alpha), they do not wait it out. While a profile grant (`srt-win profile grant`) or a forget (`srt-win profile forget`) runs, a session or command that tries to start fails with `profile_operation_in_progress`. The operation takes half a minute to many minutes on a large profile. How quickly the failure comes depends on what the starting process does: it fails at once where it asks for the grant's status, and after about three seconds where it waits for the lock. The user's jobs have to be started after the grant or forget finishes.